**Making room in the middle of a task**

Sofia is two-thirds of the way through migrating a web app to a new framework. Claude Code's indicator shows that the context window, the most text the model can consider at once, is nearly full. Starting over would discard everything agreed so far, so she has begun typing up her own summary.

Claude Code can write that summary for her:

```
/compact
```

The command condenses the conversation so far into a short recap. That frees space while preserving the essential context, and it is designed for her case: being mid-task and needing to keep going.

Had Sofia not noticed the indicator, she would probably still have been able to continue. Claude Code auto-compacts when a session gets close to the limit, so users rarely hit a hard wall.